Is there a way to tell the Claude API TypeScript client exactly which key to use? Yes: the constructor takes an options object, and the key is passed in its `apiKey` field. Reserve this for situations where injecting that specific key is required. Otherwise `new Anthropic()` with no options finds credentials in the environment, and that default is the one to prefer on a local development machine.

```typescript
const client = new Anthropic({ apiKey: injectedKey }); // only when a specific key must be injected
```